# Worked example: allowlisting Claude Code installed by npm on Amazon Bedrock

A platform team installs Claude Code with npm and runs it against Amazon Bedrock. The team works through its proxy rules in four passes.

**Installation.** Because the install comes from npm, developers don't need `downloads.claude.ai` for the native installer or the native auto-updater. The same would be true if the team distributed its own binaries. The npm route does require the package registry, `registry.npmjs.org`, since this organization runs no mirror of it; bun installs have the same requirement. Other uses of allowlisted hosts don't depend on install method, so the team keeps `downloads.claude.ai` open for plugin executable downloads.

**Model traffic.** On Bedrock, model requests and authentication go to the provider rather than to `api.anthropic.com`, `claude.ai`, or `platform.claude.com`. One exception remains: the WebFetch tool calls `api.anthropic.com` for its domain safety check. The team can allow that host or skip the check in settings:

```json
{
  "skipWebFetchPreflight": true
}
```

**Where the provider is set.** The team then checks whether Bedrock was configured in the Enterprise Admin Console. If so, developers who sign in to the organization also need to reach a set of Anthropic hosts, and a rule permitting Bedrock alone would be too narrow.

**Telemetry.** The Datadog intake hosts `http-intake.logs.us5.datadoghq.com` and `browser-intake-us5-datadoghq.com` stay off the list. They carry optional operational telemetry only, and third-party provider sessions never send to them, even where a platform has set `CLAUDE_CODE_PROVIDER_MANAGED_BY_HOST` and telemetry metrics default on. For any sessions that do use them, `CLAUDE_CODE_DISABLE_NONESSENTIAL_TRAFFIC` disables both.